A POST to `https://api.zoom.us/v2/users`, as written in the Zoom plugin's example code in anthropics/knowledge-work-plugins, sends a JSON body with an `action` field and a `user_info` object. That object holds `email`, `type` (1 is Basic, 2 is Licensed), `first_name`, `last_name` and `password`. Two headers accompany it: a bearer access token and the JSON content type.

```javascript
await axios.post(
  'https://api.zoom.us/v2/users',
  {
    action: 'create',
    user_info: {
      email: userInfo.email,
      type: userInfo.type || 1,  // 1=Basic, 2=Licensed
      first_name: userInfo.firstName,
      last_name: userInfo.lastName,
      password: userInfo.password
    }
  },
  {
    headers: {
      'Authorization': `Bearer ${accessToken}`,
      'Content-Type': 'application/json'
    }
  }
);
```